Because the JSON payloads an agent has been writing to its outbox correspond 1:1 to the real tool's arguments, going live in v1 is a short list of changes. The connector's MCP server goes into `mcp_servers`, a vault credential and an `always_ask` gate are added, and the instruction to write to the outbox comes out. Anthropic's launch-your-agent skill for Claude Code prescribes these steps for retiring its outbox mock, the default stand-in for an unwired connector on Claude Managed Agents.